Beekeepers ask an apiary app how their six hives are doing, and Claude, through the Claude API, reads each hive's sensor with a function. The developer posts every reading back as its own message the moment it arrives, then notices the lookups happening one after another rather than together.

The likely cause is how the message history is formatted. Claude's requests to run a function arrive as `tool_use` blocks, and the app's answers go back as `tool_result` blocks. For parallel tool use, collect the readings and send them in one user message, not one per turn.

That message needs one `tool_result` for every `tool_use` block in the assistant response, with `tool_result` as the first content block and any text after. A missing result or leading text produces `tool_use ids were found without tool_result blocks immediately after`.